Good facts and bad facts are two topic groups in the `deposition-prep` skill of Anthropic's claude-for-legal litigation-legal plugin. Good facts are locked in before any confrontation. They are the key favorable facts in the plugin's `CLAUDE.md` config file that this witness can establish, plus supporting documents the witness authored or received. Bad facts are confronted with documents. Since the witness will be asked about them anyway, the skill says to "get your version first" and to know how the witness will explain documents that hurt.